**Q: Claude says the username matching my brand isn't available, but I don't think anyone is using it. Can I get it released?**

Being in use is only one possible reason. A Claude username (in beta on Ultra plans) can also be unavailable because it was previously used, is reserved, is too similar to another username, or is against Anthropic's rules. The usual fix is to choose a different one. Some usernames need a quick check so they go to the right person; if you're asked to verify one, follow the steps shown or contact support. When you can't get a username you think you should have, such as your own name, your brand, or a fan or parody name, contact support. Anthropic will review the request but can't promise any username.